**For security triage, my understanding is that Claude's Sumo Logic plugin can change an insight as well as read it. Is that correct?**

That is correct. The Cloud SIEM capability of the Sumo Logic plugin for Claude lists and investigates security insights by severity, entity or status, and it can also update two things on an insight: the status and the assignee. Three tools retrieve insights: `insights___getAllInsights`, `insights___getInsight` and `insights___getInsights`. Two tools make changes: `insights___updateInsightStatus` sets the status, and `insights___updateInsightAssignee` sets who the insight is assigned to. An analyst could therefore pull up insights for one entity and then reassign one of them through natural language.